# Worked example: testing a parallel-research change in the Agent SDK workshop

Priya is working through Anthropic's Agent SDK workshop, which uses the Claude Agent SDK's Python API. Her main agent delegates research to sub-agents, workers that it launches with the `Task` tool, and she wants several topics researched at once.

**The change.** She edits a prompt, because sub-agent parallelism is prompt-driven and not code-driven. When the model issues multiple `Task` calls in one turn, the SDK runs them in parallel. Her system prompt now instructs the orchestrator (the main agent) to spawn a separate researcher for each topic in the same turn, without waiting for one to finish before starting the next.

**The test set.** The workshop notes that the SDK has no built-in eval harness yet, so she follows its manual method. She writes eight prompts, inside the suggested range of 5–10, covering what the agent should handle.

**The runs.** She runs the prompts before the edit and again after it, scoring each one pass or fail herself. Then she compares the two lists for regressions. She had asked the same question when she first enabled a sub-agent: did that make something worse?

**The cost.** The SDK prints a line such as `[done — 3 turn(s), $0.0234]` after each turn, so she can follow her spending. For scale, the workshop's four-stage guided demo at default settings runs roughly under $0.10 on Sonnet and maybe $0.30–0.50 on Opus.

**Toward production.** For a production agent, Priya would do what most teams do and build a simple harness. It holds (prompt, expected_behavior) pairs, runs them, and has a model judge the outputs.